**Which label fields are required, and can I trust them?**

*Experienced with Purview, new to Claude's Compliance API. In `purview_sensitivity_labels.labels`, what can my schema mark as non-nullable? And are the values tamper-proof?*

Only `label_id` can be non-nullable. Every entry has it, and it holds the GUID of the Microsoft Purview sensitivity label. The remaining fields, such as `entra_tenant_id`, `set_at`, and `has_protection`, can be `null` or left out, so make them optional.

The values aren't tamper-proof. Anthropic reads them from the uploaded file, and any person able to edit that file can alter or strip them before uploading. What the API reports is what the file carried at upload. The Get file metadata reference describes the individual fields. Labels are in beta for Claude Enterprise organizations.